**Q: Recommended patterns for scaling an MCP host to lots of servers and tools?**

There are two, and they control different things.

**Progressive discovery** controls *when* tool definitions enter the model's context. Definitions are brought in as the task needs them instead of all at the start of the conversation.

**Programmatic tool calling** controls *how* tools are invoked.

Both are client best practices for Model Context Protocol (MCP) host applications, such as agents, that connect to many servers and accumulate hundreds or thousands of tools. They respond to the problems that appear at that scale: loading every definition upfront wastes tokens, adds latency and degrades model performance, and passing large intermediate results through the model between sequential tool calls compounds the trouble.